`traceability_complete` is a field in the `ncr-writeup` skill of Anthropic's Claude for Manufacturing plugin. It goes false, with the reason attached, when traceability is incomplete, for example when no lot number was recorded or when the lot was recorded only at the pallet rather than the part. In those cases the suspect scope widens. Downstream, the `root-cause-capa` skill carries the widened scope forward and never re-narrows it.